So that a user sees every suggested edit before any HubSpot record changes, the findings of a deal audit can be delivered as a numbered review list with no writes attached. Items on it are marked "Propose" for a suggested change, "Flag only — no change" for something reported but left as it is, or "No action," and the user is then asked which ones to approve. Anthropic's cleanup example for crm-autopilot, a Small Business plugin skill, handles its checklist step this way.